Two mistakes make the retry of a refused Claude request pay the cache write price on the new model. One is leaving the beta off the original call, because a refusal carries a credit token only if its request had it. The other is retrying after 5 minutes have passed, when the token has expired. Both are avoided by adding the header `fallback-credit-2026-07-01` to any call that could be refused and retrying promptly, which is how the fallback credit beta on Claude Platform is meant to be used.